**I want to read the SDK's code**

*I like knowing what a library does before I ship it. Where does the Anthropic C# SDK live on GitHub? Searching turns up several .NET clients for Claude.*

The official repository is https://github.com/anthropics/anthropic-sdk-csharp, under the `anthropics` account. It is the home of the SDK that gives C# applications access to the Claude API and that you install from NuGet as `Anthropic`. One source of confusion in search results is the community-built tryAGI SDK. It used the `Anthropic` package name for versions 3.X and below and has since moved to `tryAGI.Anthropic`. From version 10 onward, `Anthropic` is the official SDK, and `anthropics/anthropic-sdk-csharp` is its repository.